**Q: The customer emailed "we signed." I assume `crm-autopilot` will move the deal to the right stage for me during a cleanup?**

It won't. The deal-stage check in `crm-autopilot`, a skill in Anthropic's small-business plugin, is flag only: the skill tells Claude never to change HubSpot's `dealstage` field automatically. What the check does is look for signs that the deal has moved. Those signs are explicit language in emails or meeting notes, such as "we're moving forward," "we signed," or "we went with [competitor]," or a change in meeting cadence. Your customer's email counts as evidence, so Claude is instructed to surface it and leave the stage decision to you.